`max_tokens` and `refusal` are two values of `stop_reason`, the Messages API field that explains why Claude stopped. `max_tokens` means the reply was cut off: the Python client in the 2026-07-28 Model Context Protocol (MCP) client tutorial displays the partial text, labels it as incomplete, and leaves it out of the conversation history. `refusal` means Claude declined to answer: the client reports this and deletes the query from the history, using `history_length`, the message count recorded before the query was added.

```python
if response.stop_reason == "refusal":
    del self.messages[history_length:]
    final_text.append("[The model declined to answer; the query is not kept in history]")
    break

final_text.extend(content.text for content in response.content if content.type == "text")

if response.stop_reason == "max_tokens":
    final_text.append("[Reply cut off at the max_tokens limit]")
    break
```